An executive assistant has ten minutes to brief her director on a vendor negotiation. One of the company's tools has been throwing errors all morning, and she worries that it will stall her whole search.

The `search` skill in Anthropic's enterprise-search plugin is written to prevent that. It tells Claude to run all sub-queries, the searches tailored to each connected tool, simultaneously: "Do not wait for one source before searching another." Sources that fail or return errors are noted, but one failure must not block the others. If the troubled tool fails, the searches in her other connected tools still proceed.

For each source, Claude is also told to capture results with their metadata: timestamps, authors, links and source type. Those details record who wrote each item, when it was written, and which kind of tool it came from.